**If I run `/returns` from Anthropic's private-equity plugin without any deal numbers, it's supposed to ask me for them, correct?**

Correct. In Anthropic's GitHub repository anthropics/financial-services, the private-equity plugin's `/returns` slash command, which builds IRR/MOIC sensitivity tables (internal rate of return and multiple on invested capital), gives Claude a two-part rule about inputs:

```
If deal parameters are provided, use them. Otherwise ask the user for entry EBITDA, valuation, and financing assumptions.
```

When you supply deal parameters, Claude is told to work from those. When you supply none, the command has Claude request three things from you: entry EBITDA (earnings before interest, taxes, depreciation and amortization), valuation and financing assumptions.